**Briefing: General Availability of the Claude Enterprise Plugins API**

Anthropic announced in the Claude changelog that the Plugins API became generally available. The entry, filed under the Claude product for IT and admins, describes an interface through which Claude Enterprise admins manage their organization's plugins from their own tools and release pipelines.

**Who can use it.** The Plugins API is available to eligible Claude Enterprise organizations.

**What it manages.** Four management operations make up the core of the API:

- listing the plugins in the organization
- publishing new plugins, and new versions of plugins
- choosing which version of a plugin members get
- setting who can use each plugin

The last two are separate controls. One decides the version that members receive, and the other decides which people can use a given plugin.

**What it lets admins inspect.** Two further capabilities concern review rather than change. An admin can download the files of a plugin version in order to review them. An admin can also check the contents of a Git marketplace before connecting it, so the check takes place while the marketplace is still unconnected.

Taken together, the generally available Plugins API covers six activities for eligible Claude Enterprise organizations: listing, publishing, version selection, access setting, downloading a version's files, and checking a Git marketplace ahead of connection.